Users who already have their own protocol template can apply it when generating a clinical trial protocol with Anthropic's clinical-trial-protocol skill. The template has to be a file in .md format, and the user drags and drops it into the chat. Providing one is optional: typing 'skip', or giving nothing, means the default templates in the `assets/` directory are used instead. This choice is presented in Step 2.5 of the Clinical Trial Initialization Skill in the anthropics/healthcare repository.